**`Anthropic::GoogleCloudClient` takes values, not an endpoint**

`Anthropic::GoogleCloudClient`, the beta Ruby client for Claude Models on Google Cloud (Anthropic managed), constructs its endpoint from a project ID, a workspace ID and a location, as the other SDK clients for this platform do. Never type the endpoint into SDK code. With `ANTHROPIC_GOOGLE_CLOUD_PROJECT` and `ANTHROPIC_GOOGLE_CLOUD_WORKSPACE_ID` set, this is enough:

```ruby
client = Anthropic::GoogleCloudClient.new
```

`ANTHROPIC_GOOGLE_CLOUD_LOCATION` defaults to `global` and should be left there.